The Claude Security plugin for Claude Code verifies every finding before it appears in a report, and this holds at any effort level (effort is how much work a scan does). Each candidate vulnerability goes to independent verifiers whose job is to disprove it. They work from the code rather than from the write-up of the candidate, and they are told to call it a false positive unless they can confirm a real path to exploitation. Candidates that fail this test are discarded and never shown to the user. That is why the plugin's reports stay short.